**Q: I created an `anthropic_beta_tunnel` with Terraform and it applied cleanly, so I assume MCP traffic is already flowing through it. Is that right, and how does Anthropic decide which URLs use the tunnel?**

Not on its own. An MCP tunnel, which lets Anthropic reach MCP servers inside a private network, refuses MCP traffic until it has a certificate. In the Anthropic Terraform provider, that certificate is a separate resource, `anthropic_beta_tunnel_certificate`, so a tunnel without one carries nothing.

Routing is decided by hostname. Each `anthropic_beta_tunnel` has a read-only `domain` attribute, and any MCP server URL whose host is a subdomain of that `domain` is sent through the tunnel. To use the tunnel, give it a certificate and make sure your MCP server URLs have hosts under its `domain`.